**Why not query months of usage to confirm IDs are arriving?**

Two things go wrong with a wide date range when you check whether Claude API requests carry end customers' user profile IDs. The query can time out, and the totals include requests sent before your code added any ID. The newest traffic has its own catch, since data may take as long as 24 hours to appear, though within 4 hours is typical. These limits belong to the usage report in the beta Usage and Cost Analytics API, which also supports this check on Claude Models on Google Cloud (Anthropic managed).